**Redirect URIs: HTTPS, fragments, and error redirects**

Redirect URIs in Claude Platform OAuth (beta), the addresses to which `auth.claude.com` returns the browser, follow two format rules: they use HTTPS, and they contain no fragment. HTTP is permitted for local-development URIs on `localhost`, `127.0.0.1`, or `[::1]`. Registration also decides where errors go. `auth.claude.com` delivers an error to the redirect URI only if the request's `redirect_uri` matches one registered on the app. Given any other value, it doesn't redirect the browser.